An import higher up in the entry point, or one buried in a module loaded earlier, can bring in `httpx` or `httpcore` before an application has redirected them to `httpx2` and `httpcore2`. For an application adopting `anthropic` Python SDK 1.x, which uses the `httpx2` fork, the result is a `RuntimeError` at the redirect. Nothing may precede the two lines that perform it. Running the redirect twice is safe, since the repeat does nothing. The function that enforces this ordering is `httpx2.alias_httpx()`.

```python
import httpx2

httpx2.alias_httpx()
httpx2.alias_httpx()  # no-op
```